401 Unauthorized from the Compliance API points to a problem with the key itself. There are three causes: the key is not recognized, it has been deactivated, or it has expired. The status is not one to retry unchanged. Re-enable the key or replace it with another, and only then send the request again.